Monday morning, a software vendor's sales reps report that their call-prep plugin started misbehaving after Friday's release. The engineer on duty wants everyone back on the earlier release without removing the plugin.

In a Claude Enterprise organization, the Plugins API handles this through its plugins resource, using an Enterprise Admin API key:

| Request | Action |
| --- | --- |
| `GET /v1/organizations/plugins` | List the organization's plugins |
| `POST /v1/organizations/plugins` | Upload a new plugin |
| `GET /v1/organizations/plugins/{plugin_id}` | Look one up |
| `POST /v1/organizations/plugins/{plugin_id}` | Choose the version members are served |
| `DELETE /v1/organizations/plugins/{plugin_id}` | Delete it |

She lists the plugins to find the ID, then sends `POST` to that plugin's path to roll back. The same endpoint promotes the fixed version later. The `GET` calls accept the `read:plugins` scope, and the `POST` and `DELETE` calls accept `write:plugins`.